The **Scheduled tasks** view in a Claude Code project is where the project's cloud scheduled tasks appear. Claude creates such a task when you ask for scheduled work in the project, and the task runs as threads, the sessions Claude starts in that project. Any scheduled task you create outside a project keeps working on its own. Projects are in public beta on Pro, Max, Ultra, Team, and Enterprise plans.